# Questions about storing security posture results over time

These answers concern controls returned by the Claude Compliance API endpoint `GET /v1/compliance/organizations/{organization_id}/security_posture`.

**Which field should key a control's history?**
Use `id`. It never changes and is the same for every organization. `display_name` is the English label for showing the control to people.

**Can `current_value` be compared with `desired_state` in code?**
Avoid it. The first is the value read and the second is the recommended value, and both are display text whose wording can change. `desired_state` is null when the organization has no recommended value. `current_value` is null on manual controls (those only a person can check), under `status` `not_evaluated`, and under `not_applicable` when the control applies only if another setting has a certain value.

**Should `section` be a closed enum?**
No. The ten values are `identity_access`, `data_privacy`, `capabilities`, `connectors_integrations`, `healthy_adoption`, `chats_desktop_mdm`, `cowork_admin_console`, `cowork_desktop_mdm`, `claude_code_admin_console` and `claude_code_managed_settings`. More can be added, and an unfamiliar one is a section of its own.

**What does a control's `attestation` record about its origin?**
`attested_at` is a date-time. `attested_by` holds `type` `user_actor` and a `user_id` starting with `user_`. Allow it to be null, which happens when the response's `comments_status` is `not_permitted`, when the organization does not have showing who attested enabled, when the person's account has been deleted, or while Anthropic holds this back for every organization.

**How much room does `comment` need, and who wrote it?**
It holds up to 2,000 characters and is null unless `comments_status` is `available`. As the text of the last save, it can retain words written by an earlier administrator.